Because a "details" or "notes" column is the one that gets truncated, it belongs in the last position of a Claude for Legal dashboard table. The other columns carry over from the original output, cut down to fit a screen. Readers can sort and filter the table, and color marks severity or status. These requirements are set by the dashboard template, `references/dashboard-template.md`, in Anthropic's claude-for-legal repository.